**How do I tell Claude that a screenshot failed?**

With the computer use tool (`computer_toolset_20260801`) on the Claude API, my capture sometimes throws an exception. What message carries that back?

**Answer:** Report it as a `tool_result` inside a `user` message, with `is_error` set to `true` and a short description of the problem:

```json
{
  "role": "user",
  "content": [
    {
      "type": "tool_result",
      "tool_use_id": "toolu_01A09q90qw90lq917835lq9",
      "toolset_name": "computer",
      "content": "Error: Failed to capture screenshot. Display may be locked or unavailable.",
      "is_error": true
    }
  ]
}
```

The `tool_use_id` is the ID of the call that failed, and `toolset_name` stays in place as on any successful result. If the call was one of several in the same turn, don't run the ones after it. Answer each with an error result reading "Not executed: an earlier computer action in this turn failed."